To attach an already registered customer-managed encryption key to a workspace on Claude Platform on AWS, a principal needs permissions from two services. On the AWS KMS key, it needs `kms:DescribeKey`, `kms:Encrypt`, and `kms:Decrypt`. On the Claude side, the step is treated as an operation on the workspace. The IAM action that permits it is therefore `aws-external-anthropic:CreateWorkspace` or `aws-external-anthropic:UpdateWorkspace`.